"Office Hours with Boris Cherny" is an Anthropic interview series hosted by Boris Cherny, the creator of the coding agent Claude Code. In it, Cherny talks with technical leaders about what is changing for their teams, from how they build with Claude Code to organization design and the shifting workflows that come with it. One installment, titled "Building the case for leaders who ship with DoorDash," is a conversation with Andy Fang, co-founder and CTO of DoorDash.